The Anthropic Computer Use Demo README addresses screens that fall below XGA, the 1024x768 resolution it recommends to developers implementing computer use themselves. For lower resolutions or smaller devices, such as mobile devices, it advises adding black padding around the display area until it reaches 1024x768. Higher resolutions get the opposite treatment and are scaled down to XGA.